To save time, Lucía pasted one public key into the config file of the small service that accepts Claude's calls to her shipping system, and she let the library accept any algorithm.

Both shortcuts need to go. Claude Tag signs the identity tokens it sends through Federated agent access with keys published as a JSON Web Key Set (JWKS) at `https://identity.anthropic.com/agents/jwks.json`. That document is public and needs no authentication. The signature check verifies the token against a key from this set and accepts ES256 only, rejecting any other `alg`, including `none`.

Signing keys rotate, so a single pinned key is the wrong approach. Lucía's gateway should select the key by the token's `kid` header and refetch the JWKS on an unknown `kid` before rejecting the token. Most JWKS libraries do this by default. A valid signature doesn't identify her organization, so the subject check is still required.